During a cleanup, someone at a comic-book publisher removed what looked like an unused entry in the claude.ai admin settings. The next morning, Claude couldn't reach the release-calendar server, the log showed `invalid credential`, and a developer went looking for an undo button.

There isn't one. Removing an MCP tunnel in Claude Enterprise archives it, and archiving is permanent. A tunnel client pointed at an archived tunnel logs `invalid credential`, and the fix is to create a new tunnel with the Helm setup or the Docker Compose setup.

If the tunnel turns out not to be archived, consider the other causes of the same message. One of them can't be corrected in the deployment: when your plan or compliance configuration rules out tunnels, the client also logs `invalid credential`, and the step is to contact your Anthropic account team.